An MCP (Model Context Protocol) tool may return a resource link or content in a MIME type that the Claude API doesn't support. In the Anthropic TypeScript SDK, if that tool came from the beta `mcpTools()` helper and is being run by `anthropic.beta.messages.toolRunner()`, the failure goes to Claude as a tool result marked `is_error: true`. That differs from `mcpMessages()` and `mcpResourceToContent()`, the prompt and resource converters, which throw `UnsupportedMCPValueError` for the same kind of value.